No code of the plugin's own executes when a developer uses Anthropic's Claude Code plugin for commerce agents. Its commands work by reading the reference repo, anthropics/commerce-agents, as they run, whether that is the current checkout, a local clone, or a fresh one. Typing a command is optional, because commands and skills alike load once the conversation matches their description. The plugin that behaves this way is commerce-builder.